**Q: Our RAG app pulls the right section of a report for Claude, so the answer should be complete, shouldn't it?**

Not necessarily. A known pitfall of Retrieval Augmented Generation (RAG) is that the chunks you include, meaning the pieces of the document selected for the prompt, might not contain all the context Claude needs. Finding the most obviously matching section doesn't guarantee that everything important came along with it.

Consider a financial report and a question about the company's risks. If your application includes only the "Risk Factors" section, the prompt may miss important context from the "Strategy Outlook" section, which addresses how the company plans to handle those risks. That material never reaches Claude. This is why intelligent selection of which chunks to include counts as one of RAG's key components.